# Walkthrough: ranking the heaviest callers in Python

A platform team wants to know which identities sent the most requests in September. The Usage and Cost Analytics API (beta) answers this with the `actor` dimension, and the Anthropic Python SDK sends the required headers and fetches further pages automatically.

```python
import anthropic

client = anthropic.Anthropic()

rows = client.beta.organization.analytics.usage.list(
    starting_at="2026-09-01T00:00:00Z",
    ending_at="2026-10-01T00:00:00Z",
    group_by=["actor"],
    order_by="requests",
    limit=25,
)

for row in rows:
    print(f"{row.group.actor}: {row.usage.requests}")
```

Since `order_by` is `requests`, the rows are ranked by request count over the whole month, and the busiest actor prints first. The `order=asc` parameter reverses the ranking. `limit` sets only the page size, so the loop continues past 25 rows.

The list can mix several kinds of caller. Each `actor` is an object with a `type` that tells them apart: a user, a service account, a federated cloud identity, or an API key. Federated identities are AWS or Google Cloud principals and occur for organizations that access Claude through their cloud platform. A key becomes the actor only when none of the other identities is behind the request. One row may show `actor` as `null`, which collects usage that no identity can be assigned to.

A follow-up query on a key from a Claude Console organization needs the right filter. `actor_ids[]=apikey_...` returns only requests attributed to the key itself, which corresponds to a key's row in this ranking. `api_key_ids[]=apikey_...` returns everything the key authenticated, including requests credited to a user or service account.